Tomasz is writing a small dashboard for a logistics firm that runs Claude Managed Agents. His database stores a session ID for every shipment inquiry, and he has been trying to fetch the history of a particular thread using that ID alone.

The beta List Session Thread Events endpoint in the Claude API needs two identifiers, both placed in the URL path and both strings. The first, `session_id`, names the session. The second, `thread_id`, names the thread inside that session whose events should come back. The path has this shape:

```
GET /v1/sessions/{session_id}/threads/{thread_id}/events
```

Tomasz therefore needs to keep the thread ID next to the session ID in his records. With both values substituted into the path, the request lists the events of exactly that thread.